# Design Note: Two Front Ends, One Options Object

Anthropic's `agent-sdk-workshop` repository configures its Claude Agent SDK agents, written in Python, in two ways that look different to a participant. This note describes where they differ and where they converge.

**What the participant touches.** The guided demo offers three booleans to flip. The breakouts, which are the workshop's assemble-it-yourself exercises, ask for a choice of tool categories, a choice of sub-agents and a system prompt that is edited directly. The prompt shows how much more is exposed. In the guided demo it was locked in `agent.py`, while the `00-warmup` breakout hands it over as `SYSTEM_PROMPT`, which the participant can rewrite at will.

**What the code does with that input.** Each style has one function that produces the SDK's options:

| Style | Function | Location | Method |
|---|---|---|---|
| Guided demo | `build_options()` | `01-guided-demo/agent.py` | Checks three booleans and sets SDK options directly |
| Breakouts | `_build_options()` | `02-breakouts/_shared/agent_base.py` | Reads the participant's lists and translates them to SDK options |

**Where they meet.** The two functions follow the same pattern, and each finishes by building the same `ClaudeAgentOptions` shape, which carries the SDK options for the agent. The difference lies in the input and in one step of translation: booleans are checked and acted on directly, whereas lists have to be read and converted first. A participant who moves from the demo to a breakout is changing how choices are expressed, and the shape of the options that reach the SDK stays the same.